**Four mistaken beliefs about late results**

With async tools on the Claude Messages API, a tool call can remain running, report with a running result, and deliver a late result further along in the conversation. These assumptions about that pattern are wrong.

**"A late result always destroys the prompt cache."** Usually it changes nothing cached, because it goes at the end of `messages`. Two situations differ. When the preceding response was empty or was left out of the conversation, a late result can invalidate the cache from the previous result on. When it directly follows a response ending at a `compaction` block, invalidation can begin at the call's latest result before that block.

**"Preserved thinking can't be combined with async results."** It can. Both running results and late results count as new content at the end, so the prefix check passes. Where some other edit does fail the check, the consequence depends on the model.

**"A response that matches my schema is the final answer."** Structured outputs are supported, yet Claude can end its turn with a call still running. Add a schema field that states whether the work has finished, or consult your own record of running calls before accepting the JSON as final.

**"Everything before a `compaction` block can be deleted."** That is the normal rule for compaction at a token threshold. If an async call was still running at the block, keep those messages so that the call can still accept results. The call's completion is not a signal to delete them: keep them after it ends too.